Claude can read a user's saved memory or past chats on claude.ai, get the local time, or switch to a larger model without the AI security server necessarily being asked about that call. The same goes for built-in tools that end the chat, search for other tools, suggest research or web search, or list, search for, or suggest connectors, plugins, or skills. Because the calls and results remain in the conversation, a later `prompt` event includes them, provided one occurs. Claude Enterprise organizations should expect this gap in Inference hooks `tool_call` events even with **Validate tool calls** on.